**Looking up deployment runs in Go (beta)**

Deployment runs are read from their own top-level paths: GET /v1/deployment_runs for the list and GET /v1/deployment_runs/{deployment_run_id} for a single run. A single lookup gives an `*anthropic.BetaManagedAgentsDeploymentRun`, and the list gives a cursor page of that type. These two reads are all that the Anthropic Go SDK provides on the service that covers them, `client.Beta.DeploymentRuns`, which is not nested under `client.Beta.Deployments`.

```go
client.Beta.DeploymentRuns.Get(ctx context.Context, deploymentRunID string, query anthropic.BetaDeploymentRunGetParams) (*anthropic.BetaManagedAgentsDeploymentRun, error)
client.Beta.DeploymentRuns.List(ctx context.Context, params anthropic.BetaDeploymentRunListParams) (*pagination.PageCursor[anthropic.BetaManagedAgentsDeploymentRun], error)
```